Manipulating, processing and analyzing data in the Claude Cookbook's Python notebook on Claude and MongoDB (March 6, 2024) calls for a data science library with robust data structures; the one chosen is `pandas`, imported as `pd`. Access to collections that are already pre-processed and ready to use comes from a different package in the Hugging Face ecosystem, named `datasets`. Both are on the install line of this retrieval-augmented generation (RAG) tutorial:

```python
%pip install pymongo datasets pandas anthropic voyageai
```